**Q: I'm new to administering Claude Code. How can I hand the same MCP servers to everybody in the organization without each person adding them?**

Use the `managedMcpServers` managed setting, added in Claude Code 2.1.259 on September 2, 2026. It lets an organization provide MCP (Model Context Protocol) servers to every user. Entries have the same shape as those in `.mcp.json`, so an HTTP or SSE entry you already have there shows you the format.

One restriction matters: `managedMcpServers` is for HTTP/SSE servers. Entries that name a command to run are skipped, so a server defined by a launch command won't reach your users through this setting. Your users need Claude Code 2.1.259 or later.